# Lint Rule Specification: `explicit-null-speed` for Claude Fallback Entries

**Purpose.** Our services send Claude fast mode requests (`speed: "fast"`) from eight SDK languages and want refused requests retried at standard speed. A fallback entry names the model that takes over after a refusal. This rule checks the entry's `speed`.

**Flag: client-side entry with no `speed`.** The SDK middleware would retry at `"fast"`, and a fallback model lacking fast mode replies with a 400 error. A `null` speed takes the field out of the retry. The autofix must insert `null`, never `"standard"`, on client-side entries.

**Accepted null forms.**

| Language | Pattern to match |
| --- | --- |
| Go | `ExtraFields: map[string]any{"speed": nil}` |
| Rust | `Nullable::Null` |
| Java | `.speed(Optional.empty())` |
| C# | `new BetaFallbackParam(model) { Speed = null }` |
| TypeScript | `{ model, speed: null }` |
| Python | `{"model": model, "speed": None}` |
| Ruby | `{model: model, speed: nil}` |
| PHP | `BetaFallbackParam::with(model: $model)->withSpeed(null)` |

**Warn: server-side entry with `null` under the older beta.** In server-side fallback, where the Claude API runs the attempts, the beta decides what `null` means. With `server-side-fallback-2026-07-01` it yields standard speed, and the rule passes. With `server-side-fallback-2026-06-01` it is read as an unset `speed`, which lets the attempt run fast where fast mode is available and has room. The warning suggests either moving to the July beta or writing `"standard"` on that server-side entry.